To learn whether a feature works with Claude Sonnet 5.6 or Claude Opus 5.6 on Amazon Bedrock, a developer has to look past Bedrock's general feature status. Just one Bedrock endpoint carries these models, a situation that changes only if the docs add Mantle as another option. Whatever that single endpoint is missing, both models are missing on Bedrock, so the page to check is the one for `bedrock-runtime`.